**Removing plugin copies and logs from a Mac**

Copies of plugins and log files need their own deletion step when you fully reset Claude Desktop on third-party (3P) on macOS, beyond removing the application-data directory and `~/Claude/`. The logs to delete are found in `~/Library/Logs/Claude-3p/`. For the plugin copies, the folder to delete is `~/Library/Caches/claude-hostloop-plugins/`.